All ecosystem test projects in anthropics/anthropic-sdk-typescript end up with the same versions of the packages that `@anthropic-ai/sdk` depends on, namely those pinned by the root `pnpm-lock.yaml`. The mechanism uses tarballs made from the copies in the repository's `node_modules`, set as overrides in the `package.json` of each temp copy. This happens after the frozen lockfile install and before the SDK tarball is added, and the ecosystem test runner performs it.